Choosing a US trademark confusion test turns on forum: the place the user intends to enforce, the TTAB when registration is the immediate forum, and failing those the primary commercial forum. Whichever test Claude selects has to be stated in the output. If the choice lands on the Third Circuit, the named test is *Lapp*; in the Sixth it is *Frisch's Restaurants*, and in the Seventh *Scotch Whisky Association*. This selection rule is written into `/ip-legal:clearance`, a skill in Anthropic's claude-for-legal repository.